An accounts payable clerk wants to group all outgoing payments to one supplier's address, and he is unsure whether to filter on who sent the money or on who received it.

The TRES Finance server enforces this for rollup rules, which consolidate repetitive sub-transactions into one daily or monthly entry. `recipientIdentifier` is valid only on OUTFLOW (outgoing) rules, and `senderIdentifier` is valid only on INFLOW (incoming) rules. On an outflow the sender is always the user's own wallet, and on an inflow the recipient is. The clerk's rule is an outflow, so it filters with `recipientIdentifier`.

Two pairs of fields are also mutually exclusive. `senderIdentifier` cannot be combined with `originalSenderPrefix`, and `recipientIdentifier` cannot be combined with `originalRecipientPrefix`. The tres-rollup-rules skill in the TRES Finance plugin for Claude Code tells Claude never to propose a rule that breaks these constraints.